`toFile` turns a readable stream into the value that `client.files.upload` takes as `file` in the Claude TypeScript SDK. It is a named export of `@anthropic-ai/sdk`, imported alongside the default `Anthropic` export, and the call is awaited. The stream goes first, and the third argument is an object whose `type` holds the MIME type.

```typescript
import Anthropic, { toFile } from "@anthropic-ai/sdk";
import fs from "fs";

const file = await toFile(fs.createReadStream("report.pdf"), undefined, {
  type: "application/pdf",
});
```

The Files API methods that receive this value need SDK 0.119.0 or later.